# Worked example: moving AWS files to `~/corp-aws` for SSH sessions in Claude Desktop

A team runs Claude Desktop 7.37095.0 against Amazon Bedrock and opens SSH remote sessions on a macOS host, where the Claude Code engine signs in with an AWS profile on that host. The administrator wants the AWS files outside `~/.aws` and sets two keys:

| Key | Value |
|---|---|
| `inferenceBedrockAwsDir` | `~/corp-aws` |
| `inferenceBedrockProfile` | `team-bedrock` |

The folder qualifies because it is under the home directory and isn't the home directory itself. Since `inferenceBedrockAwsDir` applies to both machines, the administrator places the device's files in `~/corp-aws` too. Had the profile name been left out, the engine would have used the profile `default` from that folder.

When a user connects, Claude Desktop passes the host the name `team-bedrock` and the folder, and nothing else from the profile. The device's AWS credentials stay where they are. The engine signs in with the host's `team-bedrock` profile, in the AWS Region from the Claude Desktop configuration. The team's `inferenceCustomHeaders` also reach the host, along with the telemetry collector's endpoint and headers. The device's profile still has work to do, because session titles, tasks, and the connection test use it.

Later the team considers making `team-bedrock` a single sign-on profile. That changes the folder decision: such a profile should be kept in `~/.aws` on host and device, because `aws sso login` saves its token in `~/.aws/sso/cache` whichever folder holds the profile. Left in `~/corp-aws`, it wouldn't let the engine sign in on a host that reaches AWS only through a proxy.